**Q: A teammate told me vaults can only be archived through the Go SDK, the same as deployments. Is that true?**

No. Deployments lack a `Delete` method, but the beta `client.Beta.Vaults` service in the Anthropic Go SDK (anthropic-sdk-go) has both `Delete` and `Archive`. Each takes a context, the vault ID, and its own params struct.

```go
deleted, err := client.Beta.Vaults.Delete(ctx, vaultID, anthropic.BetaVaultDeleteParams{})

archived, err := client.Beta.Vaults.Archive(ctx, vaultID, anthropic.BetaVaultArchiveParams{})
```

`Delete` sends `DELETE /v1/vaults/{vault_id}` and returns `*anthropic.BetaManagedAgentsDeletedVault`. `Archive` sends `POST /v1/vaults/{vault_id}/archive` and returns `*anthropic.BetaManagedAgentsVault`, the type that `Get` also returns. Because the result types differ, keep them in separate variables.